**Diffs that apply straight to the repo**

A developer reviewing an eval hill-climbing round for a Claude-powered app should be able to take any hunk of the diff and apply it to their repository as written. That works only when the diff names the real source files, so scratch paths under `.claude/hillclimb/` are avoided, and the original file is diffed even when the `/claude-api hillclimb` loop has been working on a temporary copy. The same diff documents the round and feeds the full report viewer's diff drawer. It is stored as `vN/change.patch` in the round's directory.